A product manager agrees to supervise an automated refactoring exercise and asks when his input will be needed.

According to the support-desk runbook in the GitHub repository anthropics/single-agent-loop-kit, Claude Code running the runbook's prompt stops four times and waits. After the audit, it gives a verdict with evidence for each subagent. Before the paid run, it gives the eval, the number of conversations and a token estimate. After the baseline, it reports the score, tokens used against the estimate, why each failing task failed, and any chain of subagents the eval has no task for. After the fold (the change to the `returns` subagent), it shows before and after numbers and every task that changed.

Each check-in has three parts: what it found, what it recommends and why, and one question for him, such as "Keep it?"